**Raising the usage limits of an existing Claude Team member**

To give a member on a Standard seat higher usage limits, a Claude Team plan that has a free Premium seat needs no extra seat purchase. The member is reassigned by choosing "Premium" in their Tier dropdown under Organization settings > Members. Only when every Premium seat is already taken does a prompt ask for another one to be bought, and the option is absent altogether until the plan owns at least one Premium seat. The price difference for a Standard-to-Premium upgrade is billed right away, prorated to the billing cycle.